**Authenticating to an MCP server with no human present**

Nobody is available to approve access when a CI pipeline, an automated workflow or a background service connects to a Model Context Protocol (MCP) server. Such machine-to-machine integrations don't match the core MCP pattern of interactive user consent and must authenticate some other way. This is one of the gaps that the official authorization extensions in the `modelcontextprotocol/ext-auth` repository were made to address.